The CSV usage exports from the usage analytics dashboard in the Claude admin console are suitable for chargeback, meaning the allocation of costs back to the groups that incurred them, and for financial reconciliation. What makes them fit is that they include spend per seat and per surface for Team and Enterprise plan usage. For Claude for M365 (Claude for Excel, PowerPoint, Word, and Outlook), they apply only when users sign in with their Claude accounts directly, not through a third-party platform.